A product manager at a small logistics firm spends much of her week talking through ideas with Claude, and she keeps wishing those talks ended in something she could draw on and rearrange, like a flowchart or a mind map. Whimsical, a plugin listed in the Claude marketplace on claude.com, is built for this. Its listing describes it in one line: "Create and edit flowcharts, mind maps, wireframes, and other diagrams and docs." The plugin covers editing as well as creation, so a diagram she makes can be changed later. To set it up, she opens the Whimsical page in the Claude marketplace, chooses "Add to Claude", and connects her Whimsical account.